**Q: If I hook Claude Platform up to Datadog, I'll be able to read our API prompts and responses there, correct?**

No. Conversation content, meaning prompts and model responses, is not available through the Claude Compliance API for Claude Platform. What Datadog's Claude Compliance integration ingests is audit logs from the Claude Platform. Those logs give security teams visibility into admin activity, API key lifecycle events, and authentication events across their Claude organization, for SIEM (security information and event management) and compliance use cases. The Compliance API is the interface that security platforms build on to monitor Claude activity. Claude Platform customers contact their Anthropic sales team about it, and the Datadog setup guide explains how to connect the integration.